**Q: My eval has 20 tasks. Is it true that a gap of a few points in pass rate between two configurations probably tells me nothing?**

Yes, if the gap is under 5 points, it is usually not meaningful. The eval-audit-and-sweep skill, from Anthropic's "Picking the Right Model" Code with Claude workshop in anthropics/cwc-workshops, puts it in terms of a noise floor, the size below which a difference carries little signal. At n=20, a single task is worth 5 percentage points of pass rate, so differences smaller than that are usually not meaningful. The skill tells Claude always to state the noise floor alongside the headline result when it recommends a model and parameter setting at the end of a sweep.